A site reliability engineer at a game studio is writing a report on Claude's setup in Slack. For any value that was decided at the workspace level, he wants to print which workspace it was, and he needs to know what kind of identifier to expect.

He is reading the `anthropic_beta_claude_tag_slack_workspaces` data source of the Anthropic Terraform provider (public beta), where `items.sources` names the settings level behind each value. Under `items.sources.instructions`, `items.sources.model` and `items.sources.reply_mode`, the `slack_workspace` level holds one read-only string, `slack_workspace_id`. It is the workspace's identifier and starts with `slws_`, the same prefix as a workspace's `id` in `items`.

The data source's optional argument `slack_workspace_id` shares the name but takes Slack's own identifier for a workspace, not its `id`, so he keeps the two apart.

```hcl
data "anthropic_beta_claude_tag_slack_workspaces" "report" {
  include_inherited = true
}

output "instructions_workspace_level" {
  value = data.anthropic_beta_claude_tag_slack_workspaces.report.items[*].sources.instructions.slack_workspace
}
```